**Summarizing the pieces, then summarizing the summaries**

Text doesn't have to reach Claude in a single request to end up as a single summary. You can cut it into smaller chunks, summarize every chunk on its own, and pass the collected results to one last call that merges them into a coherent overview of the whole document. In the Claude Cookbook's Python example, the per-chunk calls go to `claude-haiku-5-5` while the merging call goes to `claude-sonnet-5-5`. The Cookbook's summarization guide names this split, process and combine technique meta-summarization.